Two engineers on a contracts team disagree. One wants to spell out the summary headings in the prompt, and the other wants to paste in model summaries from last quarter. Each thinks only one method can give consistent formatting.

The Claude Cookbook guide "Summarization with Claude" (August 2024) demonstrates both in Python with `claude-sonnet-5-5` on the Messages API. Guided summarization defines the framework explicitly, for instance by listing parties, subject matter, key terms, dates and notable clauses and asking for bullets under each. Multi-shot prompting instead appends example documents with their summaries, three pairs in the guide's case. The guide notes that the formatted output from the guided prompt could likely also be achieved through examples. That is stated as likely, not guaranteed. The team can list the headings directly, or supply sample summaries that already use them and check the output.